Switching off Anthropic Human Review for Anthropic-managed storage on Claude Platform can have a second effect, and so can encrypting that data with a customer-managed key. Both actions belong to Enterprise Data Controls, granted by the same terms as the Enterprise Frontier Safeguards (EFS) beta. An organization doesn't have to take both for the effect to be possible, since either action can trigger it. What they can turn on is Access Transparency.